**A teammate told me Managed Agents is generally available and only on Anthropic's own API. Is that right?**

Both halves are off. Claude Managed Agents, cloud environments included, has beta status, and its beta header is `managed-agents-2026-04-01`. It is also offered on more than one platform. Three are supported, each in beta:

- the Claude API
- Claude Platform on AWS
- Claude Models on Google Cloud (Anthropic managed)

You can see the beta status in the Python SDK too, where the calls live under `client.beta`: `client.beta.environments.create(...)` defines a sandbox configuration, and `client.beta.sessions.create(...)` starts a session that uses it.